Steady traffic and sparse traffic call for different cache lifetimes on the Claude API. If requests sharing a prefix come in often, each use refreshes the entry with no extra charge for the refresh, and the default 5-minute lifetime is enough. If the gaps outlast 5 minutes, for example when a user returns after a twenty-minute break, a developer can pay more for prompt caching's longer option, the 1-hour cache duration.